**Postmortem: An Auto-Nudge Job That Misread `idle` in Claude Managed Agents**

**Background.** A team ran a scheduled job that looked for Claude Managed Agents sessions with status `idle` and sent each one a `user.message` reading "continue with the next ticket."

**The assumption.** A session shows `running` while the agent works and `idle` when it has finished the current task and awaits input. A new event takes it from `idle` back to `running`. The job's author concluded that any idle session was ready for a fresh message.

**Why it failed.** One status value covers several situations. A session is also `idle` when it is blocked on a `user.tool_confirmation` or a `user.custom_tool_result`, or when it has paused because its budget cap was reached. The `stop_reason` attached to the session holds more information about why the agent stopped, and the job never read it.

In two of those cases the nudge was not an accepted event:

- `requires_action`: the session is waiting on the client.
- `budget_reached`: the session is paused at its budget.

Both accept only settle events, which resolve work already in progress instead of starting new work: `user.tool_confirmation`, `user.tool_result`, `user.custom_tool_result` and `user.interrupt`. One exception exists: with async tools, a session waiting on the client usually accepts a `user.message` as well. This team's agent did not use async tools.

**Fix.** The job now checks `stop_reason` first and skips those two cases. For other sessions that are `idle`, and for `running` ones, events are accepted, and messages are queued and processed in order.